**Q: Which SDK client do I use for Claude in Amazon Bedrock, and is there anything special about the model names?**

The client for Claude in Amazon Bedrock is `AnthropicBedrockMantle`, and its usage is documented per SDK language. Model IDs there begin with the prefix `anthropic.`, including the trailing dot, so check that the ID you pass starts that way.

Watch out for a similar name: `AnthropicBedrock` is a different client, belonging to the legacy `bedrock-runtime` integration. For Claude in Amazon Bedrock, the pairing is `AnthropicBedrockMantle` with an `anthropic.`-prefixed model ID. Authentication paths, feature availability and regions are documented for this integration as well.